Dropping a tool definition or rewriting the system prompt on turn twenty of a Claude API conversation saves some input tokens but has two costs. The prompt cache starts over, and if the model runs the preserved-thinking check (a comparison of the conversation as sent), thinking blocks already in the history turn invalid. The form that avoids this is decided on turn one: declare the tools up front and mark the rarely used ones with `defer_loading`, which lets tool search load their definitions only when they are needed.